**I set `CLAUDE_CODE_TMPDIR`, but `echo $TMPDIR` in a Bash command shows a different path. Is the override broken?**

Probably not. Claude Code always honors `CLAUDE_CODE_TMPDIR` for its own temp files, while the `$TMPDIR` seen by Bash commands depends on how they run:

- Sandboxed Bash on macOS and Linux: if your override is a long path, the subprocess gets a short fallback `$TMPDIR` under the system default, because some tools fail on overly long temp paths.
- Unsandboxed Bash: the command inherits your shell's `$TMPDIR` when the shell has one.
- Native Windows, with no `$TMPDIR` in your shell: a Bash command referencing `$TMPDIR` is given your override, or `%TEMP%` if you haven't set an override.